Auto-accept mode, in which Claude Code applies changes from an approved plan without a per-edit prompt, changes the engineer's role, according to Anthropic's "The AI-native SDLC playbook." The engineer stops watching the agent make edits and instead reviews artifacts after longer autonomous sessions. The playbook adds that the mode enables parallelism across individuals and the team when used with worktrees. It also calls the mode fundamental to running the software development lifecycle autonomously and to closing the loop in Stage 6 (Maintenance).